**Which SDK method sends a photo to Claude?**

Developers new to vision on the Claude API may look for a separate call for photos. The Python SDK uses the same `client.messages.create` that handles text. What changes is the user message: where a text request has a plain string, a vision request has a list, with one entry of type `"image"` carrying a `source` and another of type `"text"` carrying the prompt. Those entries are called content blocks.

```python
content = [
    {"type": "image", "source": {"type": "url", "url": "https://example.com/image.png"}},
    {"type": "text", "text": "Describe this image"}
]
response = client.messages.create(
    model="claude-opus-5-6",
    max_tokens=16000,
    messages=[{"role": "user", "content": content}]
)
```